Keeping the bucket itself isn't enough to keep its contents reachable. With customer-owned storage on Amazon S3 in the Enterprise Frontier Safeguards (EFS) beta, reading and writing both depend on the key that encrypts the bucket's data, which is the bucket's KMS key. It must remain enabled and free of any scheduled deletion throughout the time you hold on to the bucket. Otherwise reads and writes begin failing until the key is restored. A key that someone merely disabled works as intended once you re-enable it.